Six effort levels are available for a code review in Claude Code: `low`, `medium`, `high`, `xhigh`, `max`, and `ultra`. Five flags adjust it further, namely `--fix` (which applies the findings), `--comment`, `--include-nits`, `--include-pre-existing`, and `--max-findings n|all|default`. These options belong to `/code-review`, and because `/review` is its alias, every one of them works there unchanged.

```text
/review high --fix --max-findings all
```